Blocks of zeros keep appearing in the eval results for a video game's character-dialogue system, always clustered around the same few minutes. The studio's other projects draw on the same quota, and the eval runner fires as many Claude requests as it can, resending each failure immediately.

This is a known pitfall in eval hill-climbing, the practice of changing a Claude-powered app and re-running a fixed eval. Resending with no jittered backoff is a hot retry loop. Where quota is shared, maximum concurrency combined with a hot retry loop converts someone else's burst of traffic into zero scores in your results. High concurrency, up to the rate limit, is still the recommended setting, provided retries back off with jitter. The developer fixes the retry logic and checks `errors.jsonl`; a round whose error profile differs grossly from the baseline's is void and rerun.